**How do I rebuild one of my old Claude Science Specialists by hand in Claude, and how does it get used afterward?**

Make a new plugin in Claude and give it the same skills and instructions that your Specialist had in the old Claude Science desktop app, which has closed. Plugins are the form Specialists take now that Claude Science has moved into Claude.

Once the plugin exists, Claude uses its skills and instructions in two situations: when they match the task you've asked for, or when you pick a skill yourself. Rebuilding by hand isn't the only route. Specialists also come over as plugins through claude.ai/move-claude-science, unless your organization has HIPAA compliance enabled.